**When did Claude Enterprise get the combined chat and Cowork experience? I thought that was only for individual plans.**

It started on individual plans, but it is no longer limited to them. Claude chat and Claude Cowork first came together for Pro and Max plans in September. On October 23, 2026, Anthropic announced that the same unified Claude experience was generally available for Claude Enterprise plans. One naming detail matters when you read that announcement: an editor's note says that mentions of "Max" from before October 30, 2026 include what are now the Max and Ultra plans. So the September launch covered Pro and what are today Max and Ultra, and Enterprise followed in October.